**Linking to the launch of Claude Opus 5.6**

Someone preparing a team newsletter about adopting `claude-opus-5-6` for multihour coding agents may want a link to where Anthropic introduced the model. The address to use is https://www.anthropic.com/claude-opus-5-6-and-sonnet-5-6, whose path names both Opus 5.6 and Sonnet 5.6. That page on anthropic.com is the Claude Opus 5.6 launch post, also referred to as its announcement, for the model released on December 21, 2026.